**Q: A colleague wants to take the winning hill-climbing change into our repo. Will `change.patch` apply as it is?**

It should, if it was cut correctly. Each round of hill-climbing a Claude app against a fixed eval saves its diff as `vN/change.patch`, and every hunk is meant to read as an edit you can apply directly to your repo. That requires the diff to use your real source paths, not a scratch copy under `.claude/hillclimb/`. Two special cases have their own rule. When the loop iterates on a temporary copy, diff the original file instead. When the artifact is brand new and has no earlier version, diff it against `/dev/null`.